# Worked Example: Reading Zoom Breakout-Room Errors

Breakout rooms are the smaller groups into which a Zoom host can divide a meeting. The breakout-rooms reference in the Zoom plugin for Claude (meeting-sdk skill, anthropics/knowledge-work-plugins) gives three best practices for Web SDK code. Two are checks made ahead of time: whether breakout rooms are supported, before creating any, and what a user's status is, before assigning them. The third deals with calls that fail, and it sorts errors by the method that raised them. Its example handler is this:

```javascript
function handleBreakoutError(error) {
  switch (error.method) {
    case 'createBreakoutRoom':
      if (error.errorMessage.includes('not support')) {
        alert('Breakout rooms not enabled for this meeting');
      }
      break;
    case 'assignUserToBreakoutRoom':
      if (error.errorMessage.includes('not host')) {
        alert('Only host/co-host can assign participants');
      }
      break;
  }
}
```

The handler works in two stages. The `switch` on `error.method` picks out which call failed, and `includes()` on `error.errorMessage` then looks for a particular phrase before choosing what to tell the user.

**Case 1.** An app tries to create rooms, and the error arrives with `method` equal to `createBreakoutRoom` and a message containing "not support". The handler takes this to mean the feature is not enabled for the meeting and shows "Breakout rooms not enabled for this meeting".

**Case 2.** Someone tries to place an attendee in a room, and the error has `method` equal to `assignUserToBreakoutRoom` with "not host" in its message. The handler reads this as a role problem and shows "Only host/co-host can assign participants".

**Case 3.** A `createBreakoutRoom` error arrives whose message lacks "not support". The first case matches, the `includes()` test fails, and the function ends without showing an alert, because both the method and the phrase must match.